**Q: I'm generating a chemistry handout with ReportLab. I figure I can paste the small Unicode digits like ₂ straight into my strings and they'll print fine. Any reason not to?**

They won't print fine. Anthropic's `pdf` skill in the anthropics/skills repository marks this as important: never use Unicode subscript or superscript characters (₀₁₂₃₄₅₆₇₈₉, ⁰¹²³⁴⁵⁶⁷⁸⁹) in ReportLab PDFs. According to the skill, ReportLab's built-in fonts do not include glyphs for these characters, which causes them to render as solid black boxes. The warning covers both kinds, the lowered digits used in formulas and the raised digits used for exponents. The skill's alternative is ReportLab's XML markup tags inside `Paragraph` objects: `<sub>` for subscripts, as in `H<sub>2</sub>O`, and `<super>` for superscripts.